**Briefing: Natoma in the Claude marketplace**

Natoma is a plugin with a listing in the Claude marketplace, found at claude.com/marketplace/plugins/natoma. Its tagline reads "Access all your internal tools, enterprise apps & data." The way to install it is the link labeled "Add to Claude," which opens in a new tab.

*What Natoma says it does.* The listing describes Natoma as a connection between Claude and an organization's internal tools, enterprise apps and data. It gives two purposes for that connection. The first is searching knowledge, and the second is taking real-world actions. Three actions are offered as examples: updating CRMs (customer relationship management systems), approving PRs (pull requests) and resolving IT tickets. All of this, the listing says, happens from a single interface.

*Atlassian and Jira tools.* Twenty tools are named under the listing's "Tools" heading, and the first five concern Atlassian and Jira:

- `atlassianUserInfo`
- `getJiraIssue`
- `editJiraIssue`
- `lookupJiraAccountId`
- `addCommentToJiraIssue`

Only `atlassianUserInfo` has Atlassian in its name, while the other four have Jira in theirs. Three of those four refer to a Jira issue (`getJiraIssue`, `editJiraIssue` and `addCommentToJiraIssue`), and the remaining one, `lookupJiraAccountId`, refers to a Jira account ID.